**Q:** One of my users gets "This session's file or folder on the host is missing or didn't pass a safety check." when resuming a Claude Desktop SSH remote session. In what order should I check things?

**A:** Start with the working folder, then move to the session file, all on the SSH host:

1. Confirm that the folder the session ran in still exists.
2. Confirm that the SSH user, the account the session connects as, is able to enter that folder.
3. Confirm that the session's file is present under `~/.claude/projects`.
4. Check that file's owner and its mode (permissions).

The message names both a file and a folder, so a healthy session file alone doesn't rule out the cause.